Empty time buckets are omitted by Claude's Usage and Cost Analytics API (beta): when `time_bucket_width` splits a range into `1m`, `1h`, or `1d` intervals, an interval with no usage or cost yields no row. Absence carries a second possible meaning for recent intervals. Their data might not have arrived yet, so a missing recent bucket is not proof that usage was zero.